**Smallest possible batch for a smoke test**

*Before I wire up real data, I want to confirm my .NET project can submit a Claude message batch at all. Can somebody show a full call with a single prompt in it?*

With an `AnthropicClient` named `client` from the Anthropic C# SDK, this creates a complete one-request batch:

```csharp
var batch = await client.Messages.Batches.Create(new BatchCreateParams
{
    Requests =
    [
        new()
        {
            CustomID = "req-1",
            Params = new()
            {
                Model = "claude-opus-5-6",
                MaxTokens = 1024,
                Messages = [new UserMessageParam { Content = "Hello" }],
            },
        },
    ],
});
```

`BatchCreateParams.Requests` holds one entry, labeled `"req-1"`. That entry asks `claude-opus-5-6` to answer the user message "Hello" with `MaxTokens` at 1024. The call is awaited, and `batch` is the created batch object.